**Three mistaken assumptions after archiving a compromised MCP tunnel**

Archiving an MCP tunnel in Claude Enterprise closes its connections permanently. Several pieces of the cleanup remain separate steps, and they apply only to a tunnel that has been archived.

**"The connectors need no attention."** Removing them is a step of its own, and it belongs to an Owner (Owner or Primary Owner). The Owner visits **Organization settings > Connectors** (https://claude.ai/admin-settings/connectors) and removes each custom connector that points at the tunnel domain. The step is skipped only when that tunnel's connectors are already removed.

**"Revoking the tunnel's tokens covers every secret."** An intruder who holds the connect token and a certificate's private key can run a proxy that Anthropic trusts and read your requests. The response therefore reaches past the tunnel to the servers behind it. For each server that the tunnel routes to, rotate the OAuth tokens and secrets that it issued. An authorization server counts as one of those servers.

**"A stopped stack makes the stored credentials harmless."** The credentials are deleted so that a new install doesn't use the old certificate authority (CA) again. Do the deletion with the install's own cluster context, name and directory. On Helm the credentials are Kubernetes Secrets, and on Docker Compose they are in the `data/` directory. Backups have their own timing: delete any backup of these credentials when no install uses the CA. A copy that was set aside as evidence for your security team is the exception, and you keep it.